**Managed Agents webhooks on AWS?**

*We use Claude Platform on AWS. I assumed agent webhooks were a Claude API exclusive. True?*

That assumption is wrong. Claude Managed Agents webhooks, the notifications that tell your server about major events without polling, are available on two platforms: the Claude API and Claude Platform on AWS. On each one, the feature comes through the Managed Agents API, has beta status, and covers all models. Your team on Claude Platform on AWS therefore gets the same support status as a team calling the Claude API: Managed Agents, beta, all models. The required beta header for the feature is `managed-agents-2026-04-01`.